Dele has just become office manager at a regional bakery chain. His first-month list is long: add a new shop and its hires, get pay out, pull a headcount report for the owner, and set up a new benefit. He asks whether one connection to Claude could cover that spread of chores.

The Check server in the Claude marketplace is described for this range of work. Check is a US payroll infrastructure platform, and its listing names five uses: onboarding businesses and workers, running and approving payrolls, generating audit and census reports, configuring benefits and deductions, and creating embeddable component links. Dele's new shop and hires fall under onboarding, his pay run under running and approving payrolls, and his benefit under configuring benefits and deductions. The server does this by connecting Claude to the Check Payroll API.